To resume work after verifying a new dispatcher proxy or address, operators of self-hosted Claude Managed Agents on Kubernetes who are upgrading from 0.16.0 or earlier go from settings to dispatchers to workers and clients. Any dispatcher settings go into the sandbox values files of the old and the new release, and the chart that applies them is the running release's. A `.spec.replicas` conflict needs resolving if one appears. Each environment's sandbox-managing dispatcher then comes back at one replica, with the namespace as the only part to edit:

```bash
kubectl -n cma scale deployment cma-dispatcher --replicas=1
```

Your workers and clients restart last.